**`limit` on List Agents**

The `limit` query parameter caps how many agents come back in one page from List Agents (`GET /v1/agents`), part of the Claude API's Managed Agents beta. It is an optional number in int32 format. When it is left out, the cap is 20 results per page, and the highest value it accepts is 100.

```bash
curl "https://api.anthropic.com/v1/agents?limit=50" \
    -H 'anthropic-version: 2026-10-21' \
    -H 'anthropic-beta: managed-agents-2026-04-01' \
    -H "Authorization: Bearer $ANTHROPIC_API_KEY"
```